**Leaving a Claude Tag Bundle with zero plugins**

From the command line, stripping a Bundle of its plugins takes one flag:

```
--plugin-id '[]'
```

A Java program passes `List.of()` for the same result, a Go program passes `[]string{}`, and most other clients pass `[]`. Removal isn't always reversible, so be sure first. In every case the beta Claude Tag API (Claude Enterprise only) receives an empty `plugin_ids` list in an Update Bundle Plugins request.